An analyst at an investment firm is planning a search tool over earnings commentary full of specialist vocabulary. He asks whether a provider of text-to-vector models has anything made for his field, or something that could be adapted to his own company.

The Claude Cookbooks embeddings guide addresses both points when it introduces Voyage AI, Anthropic's preferred provider for text embeddings (numerical representations of text, given as vectors). The guide describes Voyage's embedding models as "state of the art" and links to a Voyage blog post for that description. It adds that Voyage offers models customized for specific industry domains, naming finance and healthcare as examples, and models that can be fine-tuned for a company. For the analyst, that means two options beyond a general model: a finance-domain model, or one fine-tuned for his firm.